**Where's the line between Claude API savings that cost me nothing and savings that can hurt quality?**

The line falls at effort and budgets. The levers before it are free wins: prompt caching, input-token hygiene, loop hygiene, output-token hygiene and batch processing lower what you pay without lowering output quality, so they go first. Starting with effort and budgets, and continuing through model choice and multi-model architectures, every lever trades capability for cost. That changes how you work. Apply one change at a time, run it against your project's eval, and keep or revert it based on the result, reading cost and quality together as cost per completed task.